**Q: Why did Anthropic bother adding prompt sharing to its Console? I assumed prompts are a one-developer job.**

Anthropic's account says otherwise. When it introduced shareable prompts in the Anthropic Console, the company said that developers, domain experts, product managers, and QA specialists often need to collaborate on prompts to achieve optimal results. Before the feature existed, Anthropic said, teams resorted to copying and pasting prompts between documents or chat applications. That habit led to two problems it named: version control issues and knowledge silos. Shareable prompts let teammates collaborate directly in the Console through a shared library.